Feature-flag requests are how Claude for M365, Anthropic's Office add-ins, asks `claude.ai` which features to show. The add-in sends them in every deployment, including third-party platform deployments that use the organization's own model endpoint. Each request includes the device identifier and the Office app, plus the Entra ID tenant ID when the user is signed in to Office. With a Claude account sign-in, the request also includes the user's email address, account ID, and organization ID.